A developer runs a travel-planning assistant on the Claude API. Each model call looks quick in the logs, yet a full itinerary takes far too long, and the trace shows a long chain of calls alternating with tool runs.

In a multi-turn agent like this one, the number of model calls is often the dominant part of the wait. Every call pays its own time to first token (TTFT), the delay before the model's first output arrives, so a long chain pays that delay over and over.

Two kinds of change to the agent loop address this. One makes fewer calls, for example by having tools return more each time or by moving simple steps into application code. The other makes calls overlap, for example by running independent subtasks concurrently. The developer should count calls per task, then check each change on an eval, a test set that scores quality.